Priya, a platform engineer at a logistics company, wants developers to sign in to the company's Claude apps gateway with their existing work accounts. She has registered an OAuth client with the identity provider (IdP) and needs to know the minimum to write.

Sign-in is configured in the `oidc` block of `gateway.yaml`, which connects the gateway to the IdP over OpenID Connect. Two fields are always required. `issuer` is the discovery base and must serve discovery at `/.well-known/openid-configuration`. `client_id` comes from the client registration. A third field, `client_secret`, is required unless `token_endpoint_auth_method` is `private_key_jwt`, which is certificate client authentication; in that case she leaves it out.

Secrets should not be written into the file, so she references an environment variable:

```yaml
oidc:
  issuer: https://idp.example.com
  client_id: claude-gateway
  client_secret: ${OIDC_CLIENT_SECRET}
```

Boot fails if that variable is undefined.